**I usually eyeball a few outputs after changing a prompt. Is there a more systematic way to tell whether v2 of my Claude Managed Agents agent is worse than v1?**

Score both versions against labelled data. The Claude Cookbook tutorial on prompt versioning and rollback (published April 7, 2026) uses 20 support tickets across 4 teams, each labelled with its correct routing. Every ticket runs in its own session pinned to the version under test, using `agent={"type": "agent", "id": AGENT_ID, "version": version}` on `client.beta.sessions.create` in Python. The predicted team is checked against the label, and accuracy is tallied per team. Running the same evaluation on v1 and v2 exposes regressions: in the tutorial's published run, which defaults to `claude-sonnet-5-5`, billing fell from 4/5 to 2/5 while the other teams stayed at 5/5.